**`client.Beta.Files.List()` pagination in Anthropic C# SDK 12.44.0**

`client.Beta.Files.List()` lists files through the beta Files service of the Anthropic C# SDK. Version 12.44.0 (2026-08-27) changed it to return a `FileListPage` over a `FileListPageResponse`, and `FileListParams` switched to new paging parameters.

```text
Response, before: Data, HasMore, FirstID, LastID
Response, after:  Data, NextPage
Params, before:   BeforeID / AfterID
Params, after:    Page / Ids
```

`Paginate()` was left unchanged. On the Skills side, `SkillListPageResponse` and `VersionListPageResponse` lost their `HasMore` property.